**Tracking the current engagement in Zoom Contact Center**

A Zoom Contact Center integration has to know which engagement is current, what status it is in, and what draft data belongs to it. The identifier is the `engagementId`, the status is one of `start`, `hold`, `resume`, or `end`, and drafts are kept per engagement. In the four-layer Contact Center architecture of the partner-built Zoom plugin for Claude, these items make up the Engagement State Layer.